Marek uses one Claude account for marketing work in the browser and for side-project coding in the terminal. His sales and marketing add-ons keep appearing in Claude Code, where he has no use for them. He also worries that terminal activity could alter the setup in his account.

What he sees is plugin sync. With Claude Code v2.1.273 or later signed in with a Claude account, installed plugins (packages of skills, connectors, and sub-agents) sync each time Claude Code starts. The sync goes in one direction only: it reads from the Claude account and never changes anything in it, so Marek's account setup is untouched.

To stop plugins from syncing, he sets `syncClaudeAiPlugins` to `false` in his Claude Code settings:

```json
{
  "syncClaudeAiPlugins": false
}
```